`BetaRunnableTool` is the type that defines each tool for the beta tool runner in the Anthropic C# SDK. Its `Definition` holds the tool's JSON schema, and its `Run` delegate executes when Claude calls the tool.

```csharp
var getWeatherTool = new BetaRunnableTool
{
    Name = "get_weather",
    Definition = new BetaTool
    {
        Name = "get_weather",
        Description = "Get the current weather in a given location.",
        InputSchema = new InputSchema
        {
            Properties = new Dictionary<string, JsonElement>
            {
                ["location"] = JsonSerializer.SerializeToElement(
                    new { type = "string", description = "The city and state, e.g. San Francisco, CA" }
                ),
            },
            Required = ["location"],
        },
    },
    Run = (toolUse, _) =>
    {
        var location = toolUse.Input["location"].GetString();
        return Task.FromResult<BetaToolResultBlockParamContent>(
            $"Weather in {location}: 20°C, sunny"
        );
    },
};
```